Aisha is the product manager for a design tool that is adding Claude-powered features. Her roadmap shows weeks of work to count each customer's usage and send them bills for it, and she is looking for a way to cut that work.

Linked billing on the Claude Platform, in beta since November 17, 2026, splits the job differently. The third-party platform sends the requests, and Anthropic bills the end customers directly. Anthropic hosts both the approval flow, where a customer agrees to the link, and the billing itself. Aisha's team therefore has no metering or invoicing to build for that Claude API usage. Anthropic says this lets platforms launch faster. Her engineers would start by creating an app in Console and following the steps in the docs.